An HR specialist runs an employee survey twice a year and tallies it by hand. He wants a quick way to see how Claude would cope with his data, without building anything technical.

A simple eval, short for evaluation, is the tool for this. Claude Academy's Claude 101 course gives four steps for evaluating Claude on your data:

1. Find a dataset you've manually analyzed.
2. Create prompts that ask Claude to do the analysis on your behalf.
3. Compare Claude's results to your originals.
4. Note patterns and refine your prompt accordingly.

The specialist uses last spring's survey and his own write-up. When comparing, he looks beyond the totals, since one pattern the course mentions as a possibility is right numbers with the overall patterns missed. If he sees that, he revises the prompt to ask about overall patterns.